A main-menu link that ends in a 404 "not found" error is something a site audit should report as a finding of its own. The same holds for a missing `/llms.txt` file, even though its absence is the usual case. Any page that can't be reached gets named. Claude is given these instructions by the audit checklist of the seo-ai-visibility skill in Anthropic's Small Business plugin.